The Op and Work center / cell columns are the first two on the per-operation rows of the internal cost sheet in quote-build, a skill of the Claude for Manufacturing plugin. Op holds the operation's `op_seq` together with its description. Work center / cell is filled from the part's routing, or from the machine class map, which ties each machine class to its work centers and cell.